**Q: I saw a sample response with `"source": "directory"`, so I should be able to pull Anthropic's plugin catalog from the marketplace list, shouldn't I?**

That sample value is misleading. `directory` stands for Anthropic's own catalog, and List Plugin Marketplaces (`GET /v1/organizations/plugin_marketplaces`) never lists it. The `source` field says where a marketplace's Plugins come from, and the values you will see listed are:

- `manual`, for Plugins that are uploaded
- `github`, `gitlab` or `public_git`, for Plugins synchronized from a Git repository

A value the API does not yet name is returned as stored, so your code should tolerate unfamiliar strings. This beta Claude Plugins API endpoint serves Claude Enterprise organizations only, not Claude Console organizations or ones with HIPAA readiness enabled.